**Personal rules went missing after changing the config folder**

Kwame, a contractor, set the `CLAUDE_CONFIG_DIR` environment variable on his laptop. Since then, Claude Code has stopped honoring the personal preferences he had collected in `~/.claude/rules/`, and he was about to copy every file over by hand.

Those files are user-level rules: personal markdown instructions that apply to all projects on the machine. Their usual home is `~/.claude/rules/`, but with `CLAUDE_CONFIG_DIR` set they belong in `$CLAUDE_CONFIG_DIR/rules/` instead.

Kwame has two ways forward. He can keep new rule files in that folder, or he can carry on with his existing set by making the folder a symlink to the old location. If no `rules` folder exists in the config directory yet, this creates the link:

```bash
ln -s ~/.claude/rules "$CLAUDE_CONFIG_DIR/rules"
```